An agency account manager tracks spending on AI video closely, yet he also runs Claude in auto mode to cut down on interruptions. He asks whether the check after the first segment of a multi-part ad can be skipped to save time.

The QuickDesign CLI skill says no and explains with arithmetic. A 4-segment plan at about 250 credits per segment costs about 1,000 credits. If segment 1 is broken and Claude automatically fans out the remaining three, about 750 credits are burned that didn't need to be spent, because those segments inherit the defect through the shared `--reference-audio`. The skill states that this approval gate does not compress in auto mode: the spend multiplier from segment 1 to the later segments is the same however patient the user is. Claude shows segment 1 and waits for approval.